An evaluation harness replays very long sales-coaching conversations against many models on the Claude API. Its author wants old turns summarized automatically and needs to know which models can join the test matrix.

Threshold compaction suits this: in beta on the Messages API, it has the API summarize older context when input tokens reach a trigger. Each request adds a `compact_20260112` edit to `context_management.edits` and sends the `compact-2026-01-12` beta header. On the Claude API it works with:

- Claude Fable 5.2, 5.1 and 5
- Claude Mythos 5.2, 5.1 and 5, and Claude Mythos Preview
- Claude Opus 5.6, 5.5, 5, 4.8, 4.7 and 4.6
- Claude Sonnet 5.6, 5.5, 5 and 4.6
- Claude Haiku 5.5

Claude Haiku 4.5 stays out of this matrix, since it gets compaction only through Managed Agents. Cloud platforms have their own model lists.